Tomás, a junior attorney, ran a comparison of a new regulation against his company's practices and expects it to turn up nothing. He wonders whether there is any point in keeping a record, and what the steps in between actually are.

The reg-gap-analysis skill in the privacy-legal plugin of Anthropic's claude-for-legal repository lays out five steps:

1. Scope the regulation.
2. Extract its requirements.
3. Diff them against the current state.
4. Prioritize the gaps.
5. Write the remediation plan.

At the end, the skill tells Claude to save a dated document. That applies to Tomás's case as well: in the skill's words, "Even "no gaps" gets documented." A clean result therefore still leaves a dated record of the analysis, which, like all of the plugin's outputs, is a draft for a lawyer to review.